A developer at a small telehealth-equipment vendor has a WPF desktop client that shows Zoom video, and every frame gets encoded as a PNG in memory just so the window can display it. She wants to drop that slow step.

The UI Integration Guide for the Zoom Video SDK on Windows, part of the partner-built Zoom plugin in the anthropics/knowledge-work-plugins repository, flagged this same pattern in its WPF sample as a medium-severity issue. WPF displays images as `BitmapSource` objects, while the frames arrive as a `Bitmap`. The sample bridged the two by PNG-encoding through a `MemoryStream`. The guide recommends calling `System.Windows.Interop.Imaging.CreateBitmapSourceFromHBitmap` instead, passing it the handle from `bitmap.GetHbitmap()`, and describes this as a faster alternative to MemoryStream PNG encoding.